Sailors use a passage-planning app whose tide tables come from a remote MCP tool server. The French-speaking developer labelled the connection `Météo & Marées (côte ouest)`, and requests to Claude Opus 5.6 come back with a 400.

The label is a likely cause. With the beta MCP connector on the Claude Messages API (flag `mcp-client-2025-11-20`), server names should be short and use only ASCII letters, digits, hyphens and underscores. Other names can return a 400 on Claude Opus 5.6 and Claude Sonnet 5.6. Accented letters, spaces, the ampersand and the parentheses all fall outside that set.

The name appears twice, so the developer renames it in both places and keeps them identical:

```json
{
  "mcp_servers": [{"type": "url", "url": "https://example/sse", "name": "meteo_marees"}],
  "tools": [{"type": "mcp_toolset", "mcp_server_name": "meteo_marees"}]
}
```